Microsoft Foundry comes in two hosting variants, and support for Claude's web search tool is listed separately for each. For Foundry hosted on Azure, the Messages API offers web search on all models but only as the basic tool, `web_search_20250305`, without dynamic filtering (the filtering of results by code before they reach the context window). For Foundry hosted on Anthropic, web search is listed as available in the Messages API on all models, and the listing carries no such note.